Who processes prompts and outputs depends on which AWS route to Claude a team picks. With Claude Platform on AWS, Anthropic is the data processor for inference inputs and outputs, while AWS processes billing and identity metadata. Teams that need AWS alone in the processor role should choose the AWS-operated alternative, accepting that its features follow the Amazon Bedrock release schedule and that the data retention requirement for Covered Models (such as Claude Opus 5.6) still applies there. That alternative is Claude in Amazon Bedrock (`bedrock-mantle`).